Perseus Vault — Persistent Memory for Claude is a plugin listed in the Claude marketplace on claude.com. Its job is to give Claude durable memory that carries across sessions. The plugin's listing describes it as persistent, deterministic memory for AI agents and sums up the idea in a short tagline: "They guess, we remember."